**Since Claude Opus 4.7 has a million-token window, can I ask it for a million-token reply? And could the reply include a generated image?**

No on both counts. The 1M-token figure is the context window of Claude Opus 4.7, and the length of a response has its own, smaller limit: 128K tokens of output on the synchronous Messages API. (The Message Batches API has a separate, higher output limit of 300K tokens in beta.) As for media, images go in one direction only. Claude Opus 4.7 accepts text and images as input and returns text. You can send it a screenshot together with a question and get a written answer, but its output is text, not an image.